An IT administrator's job that lists the GitHub repositories of a Claude Tag Bundle keeps failing with a 403, and his log says only "forbidden". The status alone cannot tell him the cause, because the Claude API's beta Get Bundle Repositories endpoint (`GET /v1/organizations/claude_tag/bundles/{bundle_id}/repositories`) has four specific error codes that all share HTTP status 403:

- `api_key_scope_missing`
- `claude_tag_writes_not_enabled`
- `compliance_configuration_restricted`
- `organization_level_scoped_api_key_required`

To tell these apart, the job should log the value of `error.details.error_code` from the response body along with the status. Handling written for these four codes is not complete, since the endpoint can return the API's general HTTP errors as well.